**What's the "no parallel tools" flag called outside Python?**

We're porting a Claude API integration to Go and Java services, and the snake_case name `disable_parallel_tool_use` from our Python code doesn't match those SDKs.

**Answer:** The spelling varies by SDK language:

| SDK | Name |
|---|---|
| Java | `disableParallelToolUse` |
| PHP | `disableParallelToolUse` |
| C# | `DisableParallelToolUse` |
| Go | `DisableParallelToolUse` |

All of these refer to the API's `disable_parallel_tool_use`, which belongs inside the `tool_choice` object. Set to `true`, it limits Claude to at most one tool call per response under type `auto`. Under `any` or `tool`, it yields exactly one call, on models that support forced tool use.